Lucía is sitting the California bar and asks for Evidence practice. Her worry is that she will be drilled on the general rule when California follows a different one.

The jurisdiction-rule gate in the `bar-prep-questions` skill, part of the law-student plugin in Anthropic's claude-for-legal repository, covers her case. It applies when two conditions both hold. First, the student's jurisdiction has a state-specific component, such as CA, LA, the NY Law Exam, the FL state essay or VA. Second, the subject is one where majority and state rules diverge: Evidence, PR (professional responsibility), Civ Pro (civil procedure) or Criminal. Lucía meets both. The skill then tells Claude to ask whether the session is UBE/majority-rule (UBE being the Uniform Bar Exam), state-specific or mixed. Its instruction is "Do not silently default," so Lucía chooses which rules she is tested on.